**The `instructions` field of a Claude Code channel**

`instructions` is a recommended string in the MCP `Server` constructor of a Claude Code channel (research preview), a server that pushes events into a session. Claude Code delivers it to Claude as context when the server connects. It should cover what events to expect, what the `<channel>` tag attributes mean, and whether to reply. If replies are wanted, it should name the tool to use and the attribute to pass back, like `chat_id`. A TypeScript example:

```ts
instructions: 'Messages arrive as <channel source="your-channel" ...>. Reply with the reply tool.',
```